**One of our linked customers has no credit left that can pay, but they're mid-demo and I want their request to go through. Options?**

Send the request again as one that you pay for. Under Linked billing (a beta feature of Claude Platform OAuth), when Anthropic can't charge the customer, the Claude API refuses the request and never shifts the cost to you automatically. Covering it is a choice that you make with a new request from your operator service account, either without `billing_policy` or with this in the body:

```json
{
  "billing_policy": { "bill_to": "self" }
}
```

A request that sends `billing_policy` needs the beta header `user-profiles-billing-2026-10-01`. This route is closed if Anthropic has limited your organization to billing customers.